Some automated agents publish their output under their own identity, and that output then affects work belonging to another person. An automated reviewer whose verdict appears on a pull request is a case of this kind. For such situations, the Claude marketplace plugin AWS Startups Solution Architecture provides a skill named `agentcore-patterns`.